**A monitor that missed the switch-off**

Hannah, a site reliability engineer at a travel company, wrote a job that polls the Claude Desktop configuration through the Admin API and posts in chat when something changes. It compares the `checksum` field between runs. A colleague disabled the configuration during a test, and the job stayed silent.

The job was watching the wrong field. In the response from `https://api.anthropic.com/v1/organizations/desktop_config`, `checksum` is a digest of `config` and `group_settings` as returned. It leaves out `status`, the field that says `active` or `disabled`, so turning the configuration off doesn't show up in it.

The field for detecting changes is `version`, an integer that increases with every change. Hannah's job should store the last `version` that it read and alert when a later read returns a higher number. For the chat message, `updated_at` gives the time of the last change.